**Code review: a Python RAG service using Voyage embeddings and Claude API streaming**

The comments rely on facts in the evaluation set of the Claude Cookbook guide "Retrieval augmented generation" (July 2, 2024). Here `events` is the service's own iterator of event names and payloads, and `show` is its display function.

```python
import json
import numpy as np

def similarity(a, b):
    return np.dot(a, b) / (np.linalg.norm(a) * np.linalg.norm(b))

for name, payload in events:
    if name == "content_block_delta":
        tool_input = json.loads(payload["delta"]["partial_json"])
```

**Comment 1, simplification.** Voyage embeddings come normalized to length 1, so dividing by the norms changes nothing. `np.dot(a, b)` alone is equivalent to cosine similarity for these vectors.

**Comment 2, bug.** The loop assumes that every delta has `partial_json`. Claude API streaming has two kinds of content block delta: input JSON deltas use `partial_json`, while text deltas put their update in `text`.

**Comment 3, bug.** A streamed `tool_use` block arrives as partial JSON strings. Collect them and parse once `content_block_stop` is received:

```python
buffer = ""
for name, payload in events:
    if name == "content_block_delta":
        delta = payload["delta"]
        if "partial_json" in delta:
            buffer += delta["partial_json"]
        elif "text" in delta:
            show(delta["text"])
    elif name == "content_block_stop" and buffer:
        tool_input = json.loads(buffer)
        buffer = ""
```

Pydantic or the SDK helpers are the named options for that parsing step and could replace the hand-written call.

**Comment 4, design question.** The pull request says that the service will poll for incoming questions. A pull-based integration is easier to implement but wastes effort on unnecessary calls. Webhooks, the push-based alternative, scale better but expose a public endpoint, which has security implications. Please state which trade-off the team accepts.